A user asks a networking app to explain what a load balancer does, then watches a spinner, possibly for several seconds. The delay comes from the app calling the Claude Platform Messages API with `client.messages.create()` in the Python SDK, which hands nothing back until the whole reply is finished. How long the wait is varies by request. To let the user read the opening words while Claude is still composing later ones, the app can have the reply delivered in small pieces of a few words each. That delivery method is called streaming.